To supply credentials when fetching a Claude Tag Bundle Domain, a Bundle's network rule, the example curl request for the Claude API's beta Get Bundle Domain endpoint sends the API key as a bearer token. The header that holds it is `Authorization`, shown on the last line:

```bash
curl https://api.anthropic.com/v1/organizations/claude_tag/bundles/$BUNDLE_ID/domains/$DOMAIN_ID \
    -H 'anthropic-version: 2026-10-21' \
    -H 'anthropic-beta: experimental-claude-tag-2026-10-21' \
    -H "Authorization: Bearer $ANTHROPIC_API_KEY"
```